Claude 4.7 and later models, along with Claude Mythos Preview (`claude-mythos-preview`), use a newer tokenizer. A tokenizer determines how text is divided into tokens, the pieces of text that a model processes. This newer one produces approximately 30 percent more tokens for the same text than earlier Claude models do, so a token count taken on an earlier model understates the count on these models.